**Q: How does the build-dashboard skill split a long table into pages? I'd like to see the actual logic.**

The skill, part of the data plugin in Anthropic's knowledge-work-plugins repository, gives a function called `renderTablePage` with a default page size of 50:

```javascript
// Efficient table pagination
function renderTablePage(data, page, pageSize = 50) {
    const start = page * pageSize;
    const end = Math.min(start + pageSize, data.length);
    const pageData = data.slice(start, end);
    // Render only pageData
    // Show pagination controls: "Showing 1-50 of 2,340"
}
```

The start index is `page * pageSize`, so page 0 begins at the first row. `Math.min` keeps the end index from passing `data.length`. Only the slice between those two indexes gets rendered, and the pagination controls report the position in a form like "Showing 1-50 of 2,340".